**Telling Claude when to search and when to answer directly**

To have Claude rely on what it knows and search only when unsure, a system prompt can say: "Answer as many questions as you can using your existing knowledge. Only search the web for queries that you can not confidently answer." One further sentence covers future events: "If you think a user's question involves something in the future that hasn't happened yet, use the search tool." This wording guides the fake `web_search` tool under the Claude API's `tool_choice` value `{"type": "auto"}` in a Python example on `claude-haiku-5-5`, found in the Claude Cookbook notebook "Tool choice", published May 15, 2024.